To authenticate a Datadog REST API call, a client sends the API key as `DD-API-KEY` and, for nearly every endpoint, the application key as `DD-APPLICATION-KEY`. A call that has a body adds `Content-Type: application/json`. The host depends on the organization's Datadog site: `https://api.datadoghq.com` serves US1, while `us3.`, `us5.`, `datadoghq.eu`, `ap1.`, `ap2.` and `ddog-gov.com` are swapped in for the others. The datadog-api skill in Anthropic's claude-tag-plugins repository documents these rules and calls the base URL `${DD_API}`.